Background requests that Claude Code makes behind a Claude apps gateway used the session's model before version 2.1.295. That release kept the session's model only as the fallback, for gateways that do not serve the preferred model. Where the gateway does serve it, the model that handles these background requests is Haiku 4.5.